**Same web search code works in my personal org but gets a 400 in my company's**

*Identical Messages API request, identical `web_search` tool entry. My work key gets `invalid_request_error`. What differs?*

Most likely an administrator at your company switched web search off. Claude's web search tool is on for every organization unless an administrator disables it, which happens in the Claude Console under Settings > Capabilities (platform.claude.com/settings/capabilities). On that page an administrator can also restrict which domains the tool searches.

While it's disabled, any Messages API request that includes the tool is rejected outright with a 400 `invalid_request_error` whose message says web search is not enabled. You won't get a normal response with an error code inside a search result. Check the error message for that wording, then ask your administrator about the setting.